The `opus` and `default` aliases both changed in Claude Code v2.1.280. `opus` started resolving to Opus 5.5 on the Anthropic API, Claude Platform on AWS, Amazon Bedrock, and Google Cloud's Agent Platform. `default` started resolving to Opus 5.5 on subscription plans and the Anthropic API. Before that release, the default on Pro and Team Standard plans had been Sonnet.